**Life of a token in the Zoom plugin's S2S OAuth with Redis pattern**

This timeline follows one Zoom access token through "S2S OAuth with Redis Caching (Production Pattern)", a Server-to-Server OAuth example from the oauth skill of the partner-built Zoom plugin in the anthropics/knowledge-work-plugins repository. The app is built on Express, and a middleware named `tokenCheck` guards its API routes.

**While the token is cached.** For each request to a protected route, `tokenCheck` places the token on `req.headerConfig`. The route handler uses that object for its call to Zoom:

```javascript
const response = await axios.get(
  `${ZOOM_API_BASE}/users`,
  req.headerConfig // Token from middleware
);
```

One token serves every request. The example counts this as a benefit and describes it as account-wide access.

**When the TTL runs out.** The token is stored under a TTL, the time to live that Redis enforces on a key. Redis handles the cleanup of the expired entry, and the app has no code for that job.

**After expiry.** The token auto-refreshes once its Redis TTL has expired. `tokenCheck` finds the cache empty and obtains a replacement from Zoom, which is why the example says the pattern needs no manual refresh logic.

**At shutdown.** The example's graceful shutdown clears the cached token on exit. A `cleanup` function, registered for `SIGTERM` and `SIGINT`, deletes the key before it closes the server:

```javascript
await redis.del('access_token'); // Clear cached token
```